Operating the work queue of a self-hosted environment from a terminal involves four actions in the Anthropic CLI (`ant`), split across two beta commands. Together they let you drive the queue and monitor it. For `stats` and `stop`, the command is `ant beta:environments:work`. For `poll` and `run`, it is `ant beta:worker`. Check the available flags before running them:

```sh
ant beta:worker run --help
ant beta:environments:work stop --help
```